Aaliyah manages renewals for a managed-services company. Her team's Zoom app already requests the permission for handling child accounts, and she now wants a weekly list of who renews soon and how much of each plan is used. She assumes this means adding a billing permission.

The classic OAuth scopes reference in the Zoom plugin, part of Anthropic's knowledge-work-plugins repository, lists the two APIs she needs in two places. "Get plan usage" and "List upcoming renewal accounts" are associated with `account:master` ("View and manage sub accounts") and also with `billing:master` ("View and manage sub account's billing info"). Since her app requests `account:master`, both calls are on the list of a scope it already has. Invoice APIs such as "List billing invoices" are different: they appear under `billing:master` and not under `account:master`.